**Should I tell the advisor its length limit in my prompt?**

*After capping the advisor's output, I wondered whether I also need to write something like "you only have a small budget, be brief" so that it doesn't get chopped off.*

The server already passes that information along. When `max_tokens` is set on the definition of the Claude API advisor tool (beta), the server emits a remaining-tokens budget block in the advisor's prompt. The advisor, which is the higher-intelligence model named in the tool's `model` field, uses that block to shape its output toward the cap. The cap counts thinking plus text for each call. It can still be reached: in that case the result block carries `stop_reason: "max_tokens"`, and the advice shown to the executor model ends up with a truncation note appended.